**Carry the conversation forward, or let the files speak?**

Halfway through porting a library catalog system to a new database layer, an agent built on Claude fills its context window. The developer's harness compacts automatically, shrinking the earlier context so work can continue, and he wonders whether that is the only way to keep going.

There is a second option. When a context window is cleared during a long task, consider starting Claude in a brand new context window rather than using compaction. Claude's latest models are extremely effective at discovering state from the local filesystem, and in some cases that ability is worth choosing over compaction. It is a choice to weigh per task, not a rule.

His project already has progress notes, a test-tracking file and git history on disk. He tries the fresh start, with a prescriptive opening prompt that tells Claude to review `progress.txt`, `tests.json` and the git logs.